Tier 1 and Tier 2 are the two support queues in the routing rules of the ticket-triage skill, part of Anthropic's customer-support plugin. Tier 1, frontline support, takes how-to questions, known issues with documented solutions, billing inquiries and password resets. Tier 2, senior support, takes bugs requiring investigation, complex configuration, integration troubleshooting and account issues. The skill has Claude recommend a destination based on a ticket's category and complexity.